**Why is there no Bedrock date in Anthropic's Claude Opus 4.5 announcement?**

*It covers the Claude API, Foundry and a couple of others. Was Amazon Bedrock forgotten, or do I just assume January 22, 2027?*

Neither. The retirement dates that Anthropic announced for Claude Opus 4.5 on November 23, 2026 applied to Anthropic-operated platforms: the Claude API, Claude Platform on AWS, Claude Models on Google Cloud (Anthropic managed) and Microsoft Foundry.

Amazon Bedrock is partner-operated, as is Claude Models on Google Cloud (Google managed). Those two set their own retirement schedules, so both the date and the model's lifecycle status can differ there. Look up Claude Opus 4.5 in the Amazon Bedrock model tables (`bedrock-mantle` or `bedrock-runtime`), or in the table for the Google-managed offering if you use that.